Stream first, message second: that is the order for starting work in a Claude Managed Agents multiagent session (beta) whose dynamic workflow runs you want to follow. A Python client hands over the request text only once it is already connected to the session's events. The connection comes from `client.beta.sessions.events.stream(session.id)`. The request then travels in this call, where `task` is a string:

```python
client.beta.sessions.events.send(
    session.id,
    events=[{"type": "user.message", "content": [{"type": "text", "text": task}]}],
)
```